**`client.beta.messages` and `client.messages`**

`client.beta.messages` is the part of the Anthropic Python SDK that handles a request containing `betas`, the list of beta names such as `fast-mode-2026-02-01`. Requests without that list go through `client.messages`. The Claude Cookbook's latency optimization notebook, which needs `anthropic` 2.2.0 or later, checks the request dictionary, selects the matching object and streams from it:

```python
client = anthropic.Anthropic(max_retries=0)

api = client.beta.messages if "betas" in request else client.messages
with api.stream(**request) as stream:
    message = stream.get_final_message()
```